**`Waiting for API response` behind a gateway in Claude Code**

The `Waiting for API response` banner can come and go while Claude thinks if Claude Code connects through a gateway. The fix is to update Claude Code to v2.1.309 or later, where the banner appears after 45 seconds without data on these connections. Earlier versions showed it after 20 seconds. Three connection types are covered:

* `ANTHROPIC_BASE_URL` set to a host other than the Anthropic API, such as an LLM gateway
* A Claude apps gateway session
* Claude Platform on AWS with `ANTHROPIC_AWS_BASE_URL` set